Everlaw's listing in the Claude marketplace makes a claim about control, speed and risk. In the listing's words, users who connect Everlaw to Claude can "Stay in control and move faster on live matters without risking confidentiality or defensibility." The statement is the listing's own description of the integration, which lets users search and explore their Everlaw database in Claude.